**Q: I have a polling thread that fetches data from a server, and I want to broadcast the results over the Zoom Video SDK command channel on Linux. How do I do that safely from a thread that isn't the main one?**

Hand the call to the GLib main loop with `g_idle_add()`, because SDK methods fail when invoked directly from background threads. The partner-built Zoom plugin in Anthropic's knowledge-work-plugins repository shows the pattern in `SendToAllFromBackground()`. It allocates a `SendCmdContext` on the heap, holding the SDK pointer and the command string, and queues it with a callback:

```cpp
struct SendCmdContext {
    IZoomVideoSDK* sdk;
    std::string cmd;
};

void CommandHandler::SendToAllFromBackground(const std::string& command) {
    auto* ctx = new SendCmdContext{m_sdk, command};
    g_idle_add(sendCommandOnMainThread, ctx);
}
```

The callback `sendCommandOnMainThread` then performs the actual broadcast on the GLib main thread. Your polling thread only needs to call `cmdHandler->SendToAllFromBackground(data)`.